**Kept messages: exact copies, no gaps, no repeats**

Kept messages are those that you send after a compaction block on the Claude API (beta header `compact-2026-09-04`). On models with preserved thinking, such as `claude-sonnet-5-5`, their thinking blocks hold only under these rules:

- Each kept message is sent exactly as it stands in your history.
- The first one directly follows the last summarized message, with nothing skipped.
- No new message is inserted at that boundary.
- No summarized message is sent again.

Breaking any one of them makes the kept thinking fail on the first later request that sends it.